While reviewing a teammate's pull request, Yevgenia notices strings such as `fdrl_xxxxxxxxxxxx` and `svac_xxxxxxxxxxxx` written in plain text in a workflow file. Her habit is to ask that anything resembling a key be moved into secrets, and she wonders whether to block the merge.

Those values are the Workload Identity Federation inputs of Claude Code Action: `anthropic_federation_rule_id`, `anthropic_organization_id`, `anthropic_service_account_id` and `anthropic_workspace_id`. The action's setup guide states that they are identifiers, not credentials. They name a rule, an organization, a service account and a workspace, while authentication happens by exchanging the workflow's GitHub Actions OIDC token for a short-lived Anthropic access token.

For that reason the four values can live directly in the workflow file, as her teammate wrote them, or in repository variables if the team prefers. Yevgenia has no need to request a move to secrets.